# Code review: a shell script that reads Compliance Settings from the Claude API

A teammate submitted a shell script that prints whether the Compliance API is enabled for the team's organization. It calls Get Compliance Settings, the Claude API endpoint that reports this, and parses the result with jq:

```bash
STATE=$(curl -s "https://api.anthropic.com/v1/organizations/compliance_settings/$ORG_ID" \
    -H "Authorization: Bearer $ANTHROPIC_API_KEY" | jq -r '.state')
[ "$STATE" = "enabled" ] && echo "on"
```

**Comment 1: remove `$ORG_ID` from the URL.** Each organization has exactly one Compliance Settings resource, and it is addressed without an identifier. The correct path is `/v1/organizations/compliance_settings`, with nothing appended.

**Comment 2: `state` is not a string.** The response is an `OrganizationComplianceSettings` object whose `type` is `"compliance_settings"` and whose `state` is a `ComplianceSettingsState`. That `state` value is itself an object in one of two shapes: `ComplianceSettingsStateEnabled`, written `{"type": "enabled"}`, or `ComplianceSettingsStateDisabled`, written `{"type": "disabled"}`. An organization with the Compliance API enabled gets this 200 body:

```json
{"state": {"type": "enabled"}, "type": "compliance_settings"}
```

Comparing `.state` with the word `enabled` fails even on this response, because jq outputs the whole nested object. The script has to go one level deeper, to `.state.type`. Reading the top-level `.type` would also be wrong, since it holds the object's label.

**Revised version:**

```bash
STATE=$(curl -s https://api.anthropic.com/v1/organizations/compliance_settings \
    -H "Authorization: Bearer $ANTHROPIC_API_KEY" | jq -r '.state.type')
[ "$STATE" = "enabled" ] && echo "on"
```